**Does Claude Desktop recognize a budget_exceeded error?**

*Our LLM gateway emits errors typed `budget_exceeded`, sometimes as 429 and sometimes as 400. Will Claude Desktop treat those as a spend limit?*

It will in Claude Desktop 20.24353.0 or later, provided two things are both true of the `429` or `400` error: its `type` is `budget_exceeded`, and its message says "budget exceeded". In that case the Code tab shows **Spend limit reached**, and the Claude tab shows **Stopped by a limit**.

Without that match, or on an older version, users of these status codes can see a general error or a card about a different problem, such as **Invalid request** in Code for a `400`. To display your own message in a **Billing issue** card, return `402`.